A payments module in Tomás's company has grown tangled over several years. Cleaning it up means touching many files in sequence, and someone then has to review the resulting pull request. Tomás worries that an AI assistant would suggest generic code that ignores how his project is actually set up.

Kilo by Anaconda, an AI coding agent listed on the Claude marketplace, is described as handling this kind of job. Its listing says that teams run Kilo with Claude models for multi-step changes, refactors and pull request reviews. On Tomás's worry about generic output, the listing states that "Everything stays grounded in your own codebase, environments and approved models." For his cleanup, that claim covers his repository, the environments his team uses, and the models his organization has approved.